**I'm putting my Zoom RTMS app behind nginx under a subpath like `/my-app/`. What do I need to change so it keeps working?**

Three things, going by the quickstart for Zoom Realtime Media Streams (RTMS) in the Zoom plugin of Anthropic's knowledge-work-plugins repository. First, the path that your Socket.IO client connects on has to match what the nginx config serves, for example `/my-app/rtms-socket`. Second, API calls need relative paths built from the current page location, so a request to `/api/sessions` becomes a request under the prefix. Third, nginx has to proxy the WebSocket location to the RTMS backend. These rules apply to deployments behind nginx with a path prefix, and `/my-app/` is only the example prefix, so substitute your own.